**Composable MCP authorization extensions**

Composable is one of four properties that the Model Context Protocol (MCP) authorization specification, version 2026-07-28, assigns to its authorization extensions, the add-ons that define further authorization mechanisms. It means the extensions are modular and designed to work together without conflicts. As a result, an implementation can adopt multiple extensions simultaneously.